**Getting a personally taken course into the team's numbers**

A training lead who wants a current member's personal-account course included in the organization's Claude Academy figures can ask that member to move the enrollment to the organization, after which it counts there. Records can also go away: a member who deletes their Claude account, or just their Claude Academy data, causes the enrollment to be deleted. Both outcomes affect what `GET /v1/organizations/academy/enrollments` in the Admin API returns.